The Claude Compliance API, which gives enterprise security and compliance teams programmatic access to Claude conversation content and activity events, has integrations from a long roster of providers. Among those that Anthropic lists are BigID, Cato Networks, Cribl, Cyberhaven, Cyera, Elastic, Forcepoint, Mimecast, RelativityOne, Rubrik, SailPoint, Smarsh, Snyk, Sumo Logic, Tenable, Trellix, Vanta and Varonis.